A support lead keeps finding three tickets for the same bug, filed from three different chat threads. He wants to know whether any lean team has handed that housekeeping to an AI teammate for more than a week or two.

Insight Health had. For the three months before Anthropic's September 14, 2026 article, the company ran Claude Tag (beta), which brings Claude into Slack, in its engineering and support channels that were free of protected health information (PHI). The reason was that alert triage had been eating into its engineers' time as customers grew. There Claude Tag investigated production alerts, filed and de-duplicated tickets, reviewed PRs (pull requests), and carried context between threads. Insight Health also used it for hiring, vendor negotiation prep, general business operations, and contract reviews, where it checked terms against call transcripts.